**How do I make a Claude Code SessionStart hook run only on brand-new sessions, and not when I resume or clear?**

Set the hook's matcher to `startup`. The matcher is the value that decides whether a hook runs when its event fires, and for `SessionStart` it reflects how the session was initiated. There are five values:

| Matcher | Fires on |
| :- | :- |
| `startup` | A new session |
| `resume` | `--resume`, `--continue`, or `/resume` |
| `clear` | `/clear` |
| `compact` | Compaction, whether automatic or manual |
| `fork` | A new session forked from an existing one |

Notice that a forked session has its own value, `fork`, and that `/clear` and compaction also trigger `SessionStart`, each under its own matcher.